Which Claude models can be reached from an OpenAI client library? All of them. A developer evaluating an older model such as `claude-opus-4-5-20251101` and a newer one such as `claude-opus-5-6` can use the same route for both, because coverage spans every model. That route is Anthropic's OpenAI SDK compatibility layer. On the Claude API platform it is provided through the Messages API and marked Available. For the full feature set, including PDF processing, citations and prompt caching, Anthropic recommends the native Claude API instead.